`body-format` and `body.representation` are how a Confluence Cloud client chooses the form of a page's content: `?body-format=X` on GET requests and `body.representation` on writes. The confluence-api skill in Anthropic's claude-tag-plugins repository marks two formats as both readable and writable. One is `storage`, a string of XHTML with `<ac:...>` macros, and the other is `atlas_doc_format`. The `wiki` format, legacy wiki markup, is write-only and deprecated.

```
GET /api/v2/pages/{id}?body-format=storage
```